**Q: Honestly, my lesson plans usually say "circulate and observe" for checking understanding. Would that count in a math plan built with `k12-lesson-differentiation`?**

It would not. The skill's math reference in anthropics/k12-teacher-skills says "Circulate and observe" does not pass, and it requires two elements under Formative Check.

The first is a mid-lesson checkpoint naming a specific trigger or artifact, for example: "After P2, scan whiteboards: if fewer than half show a correct representation, pause and remodel with a tape diagram before P3".

The second is an exit ticket with sort criteria written for this lesson, stating what a student must produce or demonstrate to land in buckets such as Got it, Almost there and Needs re-teaching. Generic bucket labels without lesson-specific criteria also fail.